**Taking Claude along on iOS or Android**

Someone who wants Claude with them while on the move can have it on either an iOS device or an Android device. Anthropic covers both platforms, so mobile access isn't limited to one of the two operating systems. A person with an Android device uses Claude for Android, while a person with an iOS device uses Claude for iOS. Together, these two apps are known as the Claude Mobile apps.